**Getting back a session window that was just closed**

Closing a Code session window in Claude Desktop stopped meaning that its arrangement had to be rebuilt by hand once v19.39161.4 (2026-12-18) arrived. That release let the user restore the just-closed window, including its sessions and layout, with the exception of third-party deployments, which lacked the feature in that version. To do it, the user goes to the Code tab and presses Ctrl+Shift+T on Windows and Linux, or Cmd+Shift+T.